**When Zoom sample code and the installed SDK disagree**

Sample code for the Zoom Meeting SDK may use method names that are out of date, and methods or types can differ from one SDK version to another. The Zoom plugin's Meeting SDK Linux reference states both cautions in its compilation tips. For a developer who needs to confirm a name or signature, it points to one authority: the header files of the SDK.